**`CLAUDE_CODE_RETRY_WATCHDOG_MAX_WAIT_MS` in Claude Code**

`CLAUDE_CODE_RETRY_WATCHDOG_MAX_WAIT_MS` caps the time, in milliseconds, that each API request spends waiting out `429` and `529` capacity errors. It applies when `CLAUDE_CODE_RETRY_WATCHDOG`, the persistent-retry switch for unattended sessions, is set. After the time is used up, the next such error ends the request. The value must be a positive whole number in plain digits, and leaving it unset means no limit on the wait. It requires Claude Code v2.1.295 or later.

```bash
export CLAUDE_CODE_RETRY_WATCHDOG=1
export CLAUDE_CODE_RETRY_WATCHDOG_MAX_WAIT_MS="1800000"  # 30 minutes
```